`phone:read:list_monitoring_group_members` and `phone:write:monitoring_group_member` are the Zoom Phone granular OAuth scopes for reading and adding the members of a monitoring group. The Zoom plugin's granular scopes reference (anthropics/knowledge-work-plugins) pairs the read scope with "Get members of a monitoring group" and the write scope with "Add members to a monitoring group". Both take an `:admin` or `:master` suffix:

```
phone:read:list_monitoring_group_members:admin
phone:read:list_monitoring_group_members:master
phone:write:monitoring_group_member:admin
phone:write:monitoring_group_member:master
```